**Is there a built-in way to test SMTP on a self-hosted Claude Managed Agents server, or do I need a separate mail client?**

The `cma-server` binary has a `check-mail` subcommand for this. Pass it two flags: `-config /etc/cma-server/config.yaml` for the settings file and `-to` with one address. It sends a test email and tells you whether the SMTP server accepted it. After you finish setting up email, run it once for each recipient address. On Kubernetes, the call looks like this:

```bash
kubectl -n cma-server exec deployment/cma-server -- /usr/local/bin/cma-server check-mail \
  -config /etc/cma-server/config.yaml -to user@example.com
```

Swap `user@example.com` for the real address each time. Docker Compose uses the same subcommand and flags through `docker compose exec`, with a different path to the binary.